SEP-2085, a Model Context Protocol (MCP) proposal created on 2025-12-05, was motivated in part by a gap in leadership succession. At that time the MCP governance document identified Justin Spahr-Summers and David Soria Parra as the project's Lead Maintainers, also called BDFLs, but it did not specify what would happen if one or both of them left the role. SEP-2085 argued that, with no defined succession process, an unexpected departure could create uncertainty about who leads the project and who holds decision-making authority.